Available seats on a Claude Team or Enterprise plan go down the moment an invite is sent, without waiting for the recipient to say yes. The seat is held by the pending invitation. Timing matters on the recipient's side too: a colleague who lets 21 days pass without accepting finds that the email invitation has expired, and the organization must re-invite them before they can join that way.